`DISCORD_STATE_DIR` is the setting that lets the Discord plugin for Claude Code run more than one Discord bot on the same machine. Each instance gets `DISCORD_STATE_DIR` pointed at a directory of its own, different from the others. This arrangement is meant for bots that have different tokens and separate allowlists.